**I've just cloned my fork of the Anthropic SDK for Rust and I'm not sure where to begin. Is there a setup step before I compile?**

Yes, there is a bootstrap script to run first. The development setup in the contributing guide for anthropics/anthropic-sdk-rust consists of two commands, in this order:

```sh
./scripts/bootstrap
cargo build
```

So `./scripts/bootstrap` comes first and `cargo build` follows it. Check the prerequisites before running either one: the SDK's development needs Rust 1.94.1 or later plus a C compiler, and Linux machines additionally need pkg-config and the OpenSSL headers.